**Q: I figured that a custom systemPrompt in the Claude Agent SDK gets added on top of the normal Claude Code instructions. Is that how it works?**

Not by itself. Setting a custom `systemPrompt` in the Claude Agent SDK replaces the default Claude Code instructions entirely, so none of those defaults remain. The AskUserQuestion HTML previews demo, a TypeScript project in anthropics/claude-agent-sdk-demos, does this on purpose: its server supplies its own system prompt to turn Claude into a branding assistant.

The additive behavior you had in mind is available too. Use `systemPrompt` with `append`, which keeps the default Claude Code instructions and adds your text to them. Choose full replacement for a new role like the demo's, and `append` when you want the defaults to stay.